Claude Opus 4.8 (`claude-opus-4-8`), Claude Opus 4.7 (`claude-opus-4-7`), Claude Opus 4.6 (`claude-opus-4-6`), and Claude Sonnet 4.6 (`claude-sonnet-4-6`) have thinking off by default and think only if the Messages API request sets `thinking`. Their supported modes differ. Opus 4.8 and Opus 4.7 accept only adaptive thinking (`type: adaptive`), where the model decides how much to think. Opus 4.6 and Sonnet 4.6 accept adaptive thinking or legacy manual extended thinking (`type: enabled` with `budget_tokens`).